**What does `ui.render (Pane) refused:` mean in Claude Code, and why does my line start with "hooks" instead of my mod's name?**

From v2.1.307, `ui.render (<site>) refused:` means the tree at that render site, the place being drawn, is over a size limit. The debug log line `ui.render (<site>): the chain settled on a tree that does not validate` means the same. Both give the site, then the reason. Earlier versions used `refused:` for any invalid tree.

A transcript line beginning with `hooks` tells you more than one loaded mod has a `ui.render` hook for that site, so inspect each of their trees. The fix is for those hooks to return smaller trees; change your own mods, and ask the authors of the others.